Did customers have to request the extra Claude API capacity that Anthropic added in July 2025? Those with usage tier 1–4 rate limits did not, because the changes applied to their accounts immediately. This held for both rate limit increases of that month: the one on July 24, 2025, which covered Claude Opus 4, and the one a week before it on July 17, 2025, which covered Claude Sonnet 4.